A head of revenue operations at a life sciences supplier is asked whether one account intelligence tool could serve several departments or only the sellers. She checks how Revealed, a healthcare sales intelligence product with a connector for Claude, is meant to be used. According to Revealed's Claude marketplace listing, three kinds of teams use it: Sales, Marketing, and RevOps, short for revenue operations. The listing names four jobs that these teams do with it. They run daily triage, they prepare for meetings, they prioritize accounts, and they ground outreach in a real, recent signal. That gives her a concrete answer for her colleagues: by the listing's own account, her team and the marketing group are among Revealed's users alongside Sales, and the uses range from daily sorting of work to outreach.